**Q: Tunnels has been in our claude.ai Organization settings since the research preview. That means we're already approved and can upgrade whenever we like, right?**

No. Organizations that joined the claude.ai research preview of MCP tunnels already have the **Tunnels** page, so seeing it proves nothing about access to the current Claude Enterprise feature. You still have to ask your Anthropic account team for access before you upgrade.

To check which of your tunnels date from the research preview, open each tunnel's page. Any one of these signs marks it as a research preview tunnel:

- It shows a **Beta** badge.
- It shows **Beta token**.
- It has no **Connect tokens** section.

An MCP tunnel is what lets members use a private Model Context Protocol server from claude.ai.